**`reranker_fn`**

`reranker_fn` is the Python re-ranker function in the Claude Academy course "Claude with Amazon Bedrock". It takes three parameters:

```python
def reranker_fn(docs, query_text, k):
```

The retriever calls it automatically after the initial hybrid search, which combines a vector index with a BM25 index. Inside, the function formats the documents with their IDs, builds a prompt containing the user's question, gets Claude's response and returns the document IDs parsed from it.